**The build-connector skill on recommending manual steps**

The build-connector skill, included in Anthropic's Small Business plugin, ends its gotcha on choosing clever over boring with this statement: "Recommending the manual step is often the right call, and owners respect being told which is which." The manual step in its example is a weekly CSV export, set against a fragile automation that drives a tool's web interface. The skill says "often," so the advice is not absolute.